# Decision guide: is the Claude Team plan for scientists right for your group?

The Claude Team plan for scientists gives discounted Claude Team seats to verified research groups. Four questions sort out whether it fits or whether another option does.

**What kind of organization employs you?** If it is a for-profit company, a contract research organization, or an industry R&D team, this plan is not the right fit. Compare the standard Team and Enterprise plans at claude.com/pricing instead.

**Do your role and field qualify?** The plan accepts applications from principal investigators (PIs) or equivalent at accredited universities and nonprofit research institutes, working in the natural sciences, mathematics, computer science, engineering, and related fields. PI eligibility is verified at sign-up. A postdoc, graduate student, or researcher can be added by the PI once the PI has been verified.

**Does your campus already have a Claude agreement?** Ask your institution before you apply. Where an agreement exists, contact your account administrator, since the plan for scientists is intended for small research groups whose institutions have no enterprise agreement in place. An institution that wants Claude Enterprise for itself can reach Anthropic at claude.com/contact-sales.

**Is a seat enough capacity for the project?** An ambitious research project may need more than a seat provides. Anthropic's grant program for such projects is AI for Science. Groups apply to it, and applications are reviewed on merit.